**Putting each element on its own line in a Claude Code mod**

To draw several pieces of text one under another, a Claude Code mod nests them inside a single container and sets its direction to a column. The container is the `Box` element, and the prop is `flexDirection` with the value `'column'`. Each entry in `children` then takes a line, so three `Text` elements give three lines in this JavaScript:

```javascript
Box({
  flexDirection: 'column',
  children: [
    Text({ children: ['Plain text'] }),
    Text({ bold: true, children: ['bold'] }),
    Text({ italic: true, children: ['italic'] }),
  ],
})
```